**Comparison: The Onboarding Conductor and Its Sub-Skills**

The TRES Finance plugin for Claude Code contains two kinds of skill that matter for onboarding. One is tres-onboarding, which drives a new entity, customer or account through eight steps. The others are sub-skills, each dedicated to one task. Every skill's instructions for Claude sit in its SKILL.md file.

| | `tres-onboarding` | Sub-skills |
|---|---|---|
| Role | Conductor that keeps the onboarding moving | Handle the details of one step |
| Low-level logic | None of its own | Held in each sub-skill |
| What Claude does | Invokes the sub-skill by name, manages transitions, keeps the user oriented | Reads the sub-skill's SKILL.md and follows it |
| Kind of request | The full pipeline | One step of the pipeline, or a single task requested alone |

A sub-skill can be reached in two ways. Inside the pipeline, tres-onboarding calls it: step 1 invokes `tres-wallets-upload` to add on-chain wallets and/or exchange accounts, and step 2 invokes `tres-data-collection-commit` to pull on-chain data for them. Outside the pipeline, a single task requested without mention of onboarding goes straight to its dedicated skill. "Add wallets" is handled by `tres-wallets-upload`, "validate balances" by `tres-asset-balance-validation`, and "run a commit" by `tres-data-collection-commit`.

The two kinds of skill are tied together by the conductor's requirements. According to its compatibility field, tres-onboarding needs the TRES Finance MCP connector and all of the sub-skills that it invokes. Those sub-skills supply the detailed instructions for each step, which tres-onboarding does not carry.